End-to-end portfolio and fund analysis for general partner teams is handled by an orchestrator agent within the Chronograph GP plugin in the Claude marketplace. Its outputs include one-pagers on portfolio companies, quarterly updates for limited partners (LPs), quarterly review packs for funds, briefs on markups and markdowns, and attribution of TVPI, meaning total value to paid-in capital. That orchestrator is `chronograph-gp-analyst`.